**When to leave `inferenceGatewayOidc` unset (Claude Desktop on 3P)**

`inferenceGatewayOidc` describes an external identity provider for gateway sign-in in Claude Desktop on third-party (3P), and not every gateway needs it. Leave the key unset when the LLM gateway runs its own sign-in and serves `<baseUrl>/.well-known/oauth-authorization-server`, where `<baseUrl>` stands for the gateway's base URL. The key is deprecated in favor of `inferenceIdpOidc` and keeps working.